The on-call engineer at a weather app company gets paged because a security sign-off in the company's Claude organization ended by itself. He searches for a setting change, finds none, and suspects tampering.

The alert came from an `org_security_control_attestation_updated` activity with `action` `lapsed` in the Compliance API's Activity Feed. An attestation is the value saved for a control on the Security posture page. It lapses when the check result or the control's current value differs from the one it was saved against. The current value can change with no setting changed, for example when Anthropic rewords it, so an empty search does not by itself show tampering.

Two details shape his follow-up. `status` is the value that ended, which may be `completed`, `accepted_risk`, or `control_failed`. The activity can also come later than its cause, so he should widen the search to earlier times.